A homework-help site routes every student's question through one backend. After Anthropic flags an exchange, a developer looks in the returned record for the student's name and finds none. On another record, the sender field is empty.

The Safety Cases API (beta, part of the Compliance API) reports the sender that Anthropic recorded, in the `actor` field of a message read. There is at most one sender per flagged message, and `actor` is `null` when Anthropic recorded none. On Claude Platform, a request sent with a workspace key shows an `api_actor` with that key's `api_key_id`, which names the backend's key.

Finding the person who wrote the prompt takes the site's own logs of message IDs. If the backend stores each message ID, such as `msg_01XFDUDYJgAACzvnptvVoYEL`, beside the student's account, the developer can look up the flagged message's ID there.